**Having Claude fix reported issues in Claude Code**

One keypress was enough to hand reported issues over to Claude as of Claude Code 2.1.105, released April 13, 2026. The user pressed `f`, and Claude worked on fixing them. The screen with this shortcut also gained status icons in its layout in that version, and it was opened with the `/doctor` command.